**Q: cma-dispatcher rejects my `ANTHROPIC_BASE_URL` and won't even print it. The URL has a password with a slash in it. What's wrong?**

The raw slash ends the host. Both `serve` and `preflight` in `cma-dispatcher` (the Kubernetes dispatcher for Claude Managed Agents) refuse, before any request and without showing the value, a base URL that is not a URL with a host or that has an `@` after a `/`, `?` or `#`. In a user name or password, write `/` as `%2F`, `?` as `%3F` and `#` as `%23`:

```
http://user:123/rest@host     refused: reads as host "user", port 123
http://user:123%2Frest@host   slash escaped
```

After the host, write `@` as `%40`. `http://host/@tenant` is refused too, because its host cannot be told apart from such a user name.